A freelance web developer picks a new default model with `/model` each morning, and each afternoon a fresh Claude Code session has forgotten it. Her dotfiles are built by a script that links everything in her home folder to read-only copies.

That script is the cause. A choice saved for new sessions from inside Claude Code, the default model included, is written to the user settings file, `~/.claude/settings.json`. When Claude Code can't write there, because another tool generates the file or it is linked to a read-only copy, the choice holds for the running session and disappears in the next.

She has two fixes. She can set the key in the tool that produces the file, so the generated version carries it, or she can replace the file with a copy she is able to write to.